**Q: I'm a contractor supporting a federal agency. What do I go through on Google Cloud to reach Claude, and what is it for?**

Federal agency employees and contractors access Claude models on Vertex AI through Google Cloud's Assured Workloads. Assured Workloads provides enhanced security and compliance controls designed for government workloads. Anthropic identified it as the access route in its April 2, 2025 announcement that Claude was authorized for FedRAMP High and DoD Impact Level 2 (IL2) workloads on Vertex AI. In practice, the first setup step is a Google Cloud environment with Assured Workloads configured for FedRAMP High or IL2, after which Claude models are available through the Vertex AI Model Garden.